**Re-discovering a target after a not-found response from Zoom MCP**

Running `search_meetings` or `recordings_list` to re-discover the target is the remedy when a Zoom MCP call may have pointed at a resource that could not be found downstream. The Zoom plugin's `zoom-mcp` skill, in Anthropic's knowledge-work-plugins repository, words the meaning cautiously as a "possible downstream resource-not-found response" and attaches it to the code `404`.